**Waiting for typed answers in the litigation-legal cold-start interview**

The litigation-legal plugin's cold-start-interview skill (anthropics/claude-for-legal) tells Claude how to handle questions that need more than a quick tap. Claude is to say "This one needs a typed answer — I'll wait" and stay on that question until the user responds. The skill says this matters most in the case-theory part of the firm-associate path, the interview branch for associates and paralegals producing work product at a firm. There, Claude should not paraphrase a half-answer and push on.